A Claude Code session can run under an agent chosen with `--agent` while keeping its system prompt as it was. That happens when the chosen agent, defined in JSON through the `--agents` flag, meets two conditions: it has no `memory` field, and its system prompt field is blank. That field is `prompt`, and leaving it empty requires Claude Code v2.1.281 or later.